After three rounds of rewriting the prompt for a chess-commentary generator, a developer decides to try something different and lower `effort`. He wonders how to be sure the new value takes hold before he pays for the whole eval.

In eval hill-climbing (repeatedly changing a Claude-powered app and re-running a fixed eval), `effort` is a config-surface lever. Model parameters and tool configs belong to the same group: unlike prompt content, they are validated server-side at create or call time. A round that changes one starts with a premise probe. He runs one case, confirms that the setting is accepted, and, where the response exposes the setting, confirms that it is echoed back. Only then does the full pass of chess positions run. His earlier prompt-only rounds did not call for this probe.